Nadia's survey tool, an MCP App that shows an interactive UI in Claude, exports both a summary and the raw responses. She fires two save requests back to back, and one of them comes back as a failure.

`app.downloadFile` (`@modelcontextprotocol/ext-apps` 1.1.2 or later) is meant for one request at a time. If the same view, meaning one rendered instance of the UI, sends a second request while the **Download file** dialog is open, one of the two ends with `isError: true`. Nadia can wait for the first result before sending the next, or put several files in one request, as in this TypeScript:

```ts
await app.downloadFile({
  contents: [
    { type: "resource", resource: { uri: "file:///summary.csv", mimeType: "text/csv", text: "total\n2\n" } },
    { type: "resource", resource: { uri: "file:///responses.csv", mimeType: "text/csv", text: "answer\nyes\nno\n" } }
  ]
});
```

Claude then shows **Download files**. If it refuses one file, it refuses the whole request.